**`ToolError` in place of raw exceptions**

`ToolError` is what a tool in the beta computer toolset of the Claude SDKs should raise (in Python) or throw (in TypeScript) after catching an exception, carrying text that you wrote. The reason is that the SDK leaves local paths visible in a computer tool's error text, and also in the text that a tool returns. Claude reads both kinds of text, cut at 4,096 characters.